To get a retail storefront on port 3000 backed by an API on port 8000, a machine with Python 3.11+ and Node 22 runs the steps below from a clone of the repository, inside a virtual environment:

```bash
pip install -r requirements.txt       # the seven packages and their pinned dependencies
cp .env.example .env                  # add ANTHROPIC_API_KEY
(cd examples && npm ci)               # the eight web apps share one workspace
python scripts/run_demo.py retail     # API :8000 + storefront :3000
```

The copied `.env` file must be given an `ANTHROPIC_API_KEY` before the demo is started. These steps are the demo quick start of Claude Commerce Agents, the anthropics/commerce-agents repository on GitHub.